`created_by` and `execution_identity` are the two identity fields in the example response of the Claude API's beta Get Session (Amazon Bedrock) endpoint, and both point to AWS IAM roles. For the sample Managed Agents session, `created_by` has type `role_actor` with an `arn` and a `role_id`, while `execution_identity` has type `aws_role` with a `role_arn`.

```json
"created_by": {
  "arn": "arn:aws:iam::111122223333:role/ExampleRole",
  "role_id": "AROAEXAMPLEID",
  "type": "role_actor"
},
"execution_identity": {
  "role_arn": "arn:aws:iam::111122223333:role/ExampleRole",
  "type": "aws_role"
}
```